**Platform availability of `thinking-binding-controls-2026-08-01`**

`thinking-binding-controls-2026-08-01` is the beta that enables the `thinking.block_binding` field. Its `prefix_mismatch_behavior` setting governs thinking blocks produced before the system prompt, tools or an earlier message changed, on models with the history-editing check such as Claude Opus 5.6. The beta is available on four platforms: the Claude API, Claude Platform on AWS, Bedrock and Vertex. Availability on Foundry is unconfirmed, which means it is established neither as present nor as absent there.